A seed set, in `/claude-api build-eval`, is the role given to examples that the user writes by hand for an eval of a Claude app. The workflow asks for five to ten of them off the top of the user's head. Such examples are usually skewed toward what is salient to the author rather than what is frequent, so they start the input set but do not make up the whole of it. Among the four input sources, hand-written examples rank third.